Each time Kwame opens Claude Code on his game studio's repository, he pastes in the same paragraph about naming conventions, the test command and a folder of generated files that shouldn't be edited. He keeps the paragraph in a notes app.

That text belongs in CLAUDE.md, a markdown file for project-specific instructions, conventions and context that Claude should know every session. Kwame writes his paragraph into it once:

```markdown
# Project conventions
- Use snake_case for asset names.
- Do not edit files in the generated folder.
```

When he runs `claude` in the project directory, Claude Code gains access to the file.

A second repository of his already has an AGENTS.md, written for other coding agents. Claude Code can read that file in place of a CLAUDE.md.